A junior operations engineer at a ticketing company has been asked to look into moving the team's Google-hosted cluster to Amazon. He has installed a tool for it but is unsure what to give it and what to type.

The Migration to AWS plugin, from the Claude plugin marketplace on claude.com, needs a project containing Terraform files, which end in `.tf` and define the Google Cloud Platform (GCP) resources. The user points the plugin at that project and gives a prompt. Its listing suggests these:

- "Migrate my GCP infrastructure to AWS"
- "Move off Google Cloud"
- "Migrate Cloud SQL to RDS"
- "Migrate GKE to EKS"
- "Estimate the cost of moving our Google Cloud setup to AWS"

If the cluster runs on GKE, "Migrate GKE to EKS" matches his task. For a cost figure on Amazon Web Services (AWS), the last prompt applies.